**Q: So I built a little tool where Claude answers questions about our product manuals, and now and then it states something that just isn't in them. A friend said that's luck of the draw and prompting can't help. True?**

Your friend is too pessimistic. These made-up statements are called hallucinations, and three techniques help minimize them in Claude's outputs. First, allow uncertainty: let Claude say it isn't sure when the manuals don't cover a question. Second, ground responses in direct quotes, so an answer rests on the manuals' actual wording. Third, verify claims with citations, so each statement can be checked against the passage that supports it. The aim of these techniques is to minimize hallucinations, which is a more modest promise than removing them entirely.